**Billed for a thinking block that failed its check**

No error and no drop doesn't always mean a conversation is healthy. If a Claude API request leaves `prefix_mismatch_behavior` unset, some models with preserved thinking can pass a block to Claude unchanged even though the content before it no longer matches what it recorded. You pay for that block, and the change in your code still needs fixing. Send the `thinking-binding-controls-2026-08-01` beta header, and `input_transformations` reports the case with reason `prefix_binding_mismatch` and type `thinking_mismatch_allowed`.